**Setting token spend for an agent or for a session**

An agent built with Claude Managed Agents can have its thoroughness set in the agent's definition, on the model object, and a session can carry a level in its model override. Omitting the value in both places does not turn the control off, because it is always on and a default level then applies. That default should not be assumed to equal the Messages API default, as the two diverge for some models. The field to set in either location is `effort`.